"If nobody starts it, who is in charge of it?" An engineering director puts this question to her team when they propose having Claude react to production metrics on its own. She likes faster response but will not accept unreviewed changes.

In Stage 6 (Maintain) of the AI-native SDLC playbook, the autonomous monitoring loop starts without a person, yet people keep three controls. A service owner triages and approves the agent's findings, which arrive as `intent.md` planning documents. Any change that results goes through the normal PR review gate. The agent may trigger only runbooks that were approved in advance, such as a rollback-deploy runbook.

To set this up, the director's team names the service owner who works the triage queue, keeps the existing PR review in place for the agent's changes, and approves each runbook before listing it as a route the agent may use.